**Maria's employer pays for her chat feature, but we cover her onboarding assistant ourselves. Do both calls use Maria's profile?**

Only the call that you cover can. In Linked billing (beta), with a user profile per person plus one linked profile for the employer's Claude organization, the payer sets the ID. Employer-paid requests send the employer's profile ID with `bill_to: "user_profile"` and the `user-profiles-billing-2026-10-01` beta header. Requests that you pay for can keep sending Maria's own ID, as this Python call does:

```python
client = anthropic.Anthropic()

message = client.messages.create(
    model="claude-opus-5-6",
    max_tokens=1024,
    messages=[{"role": "user", "content": "Hello, Claude"}],
    user_profile_id="uprof_01HV9Z",  # Maria's own profile
)
```

Leaving out `billing_policy` means that you pay. If Anthropic has limited your organization to billing customers, the Claude API refuses requests that you pay for with `linked_billing_required`.